**The four-step exit from customer-owned storage (Amazon S3, Admin API)**

Customer-owned storage lets a workspace on Enterprise Frontier Safeguards (EFS, in beta) send its data to an Amazon S3 bucket that the organization owns. Leaving it through the Admin API is a fixed sequence:

1. Detach the bucket from every workspace that uses it.
2. Hold on to the bucket while it drains.
3. Delete the bucket's External Storage, which is Anthropic's record of the bucket.
4. Remove Anthropic's access.

The steps must be done in that order, so access removal never comes before the External Storage delete.